# Comparing `phone:write` and `phone:write:admin`

Two Zoom Phone write scopes stand next to each other in the classic OAuth scopes reference that ships with the oauth skill of the Zoom plugin (`partner-built/zoom-plugin` in anthropics/knowledge-work-plugins). A scope is a named permission, and the reference lists the APIs associated with each one.

| | `phone:write` | `phone:write:admin` |
|---|---|---|
| Description | "View and manage your phone information" | "View and manage all users' phone information" |
| "Send fax" | Listed | Listed |
| "Unassign a phone number" | Listed | Listed |
| "Update a user's profile" | Listed | Listed |
| "Delete a voicemail" | Listed | Listed |
| "Create a call queue" | Not listed | Listed |
| "Create a shared line group" | Not listed | Listed |
| "Add BYOC phone numbers" | Not listed | Listed |

Many user-level APIs appear under both scopes. Besides those in the table, the shared entries include "Assign calling plan to a user", "Delete a call recording" and "Add an extension's inbound block rule".

The lists diverge on APIs for groups that handle calls. Only `phone:write:admin` is associated with creating call queues and adding members and numbers to them, with creating, updating and deleting shared line groups, and with managing monitoring groups and call pickup group members. Adding and updating call handling settings, and updating an auto receptionist policy, also belong to the admin list alone.

Account-wide number management is a second point of difference. The admin scope's entries include creating, activating, assigning, updating and deleting phone numbers, adding BYOC phone numbers, and adding, updating and removing peering phone numbers. It also lists "Assign a phone number to SMS campaign".